The image for the Claude Gateway Terraform (Cloud Run) example in anthropics/claude-code is built by the user with `docker build`, targeting `linux/amd64` with provenance turned off and using `../Dockerfile`. Docker is first configured to authenticate to `us-east5-docker.pkg.dev`, and the tagged image is pushed afterward. `${VERSION}` is the Claude Code release version, and `<project>` is the user's project.

```bash
gcloud auth configure-docker us-east5-docker.pkg.dev --quiet
docker build --platform=linux/amd64 --provenance=false \
  -f ../Dockerfile -t "us-east5-docker.pkg.dev/<project>/claude-gateway/gateway:${VERSION}" ..
docker push "us-east5-docker.pkg.dev/<project>/claude-gateway/gateway:${VERSION}"
```